A run that finishes quickly and touches all 80 documents has shown speed and coverage, which is what splitting the reading across agents provides. To raise the quality of the findings in a Claude Managed Agents (beta) dynamic workflow run, the system prompt asks for a second agent to go over each document and look for what was missed. For 80 documents read one per agent, that means about 80 more agents. This addition, the review of every item, is the part of the design that improves quality.